A crossword publisher's hint generator resells Claude to puzzle magazines through Claude on Amazon Bedrock (`bedrock-runtime`), using an earlier TypeScript SDK. To credit each request to the right magazine, the developer passed `body` an object holding nothing but the ID, assuming it would be merged into the request.

It isn't merged. A user profile ID attributes a request to an end customer, and an earlier `bedrock-runtime` SDK needs `user_profile_id` added by hand. In TypeScript, the `body` option replaces the whole request body, and so does `MessageCreateParams.FromRawUnchecked()` in C#. Every field of the request therefore has to travel with the ID:

```json
{
  "model": "<your model ID>",
  "max_tokens": 1024,
  "messages": [{"role": "user", "content": "Hint for 12 across"}],
  "user_profile_id": "uprof_011CZkZCu8hGbp5mYRQgUmz9"
}
```

Streaming requests keep `stream: true` too, because the SDK builds the URL from `model` and that field.